**Respond in all channels**, which appears as **Respond in channels** on some organizations' **Slack** page in the Claude Tag admin settings, has no effect on direct messages from members who have connected a Claude account. Turning it off leaves those members' DMs with Claude working. Members without a Claude account are a different case, because their DMs bill to the organization only when Claude is on for the workspace.